**New GitBook site from existing content: does the Claude plugin handle the repo setup, or only the pages?**

It handles the repository too. In the GitBook plugin for Claude, the `configure-site` skill creates and maintains GitBook documentation sites end-to-end. It designs the site's structure from your source content, scaffolds a Git monorepo, and sets up the remote on GitHub or GitLab. The skill also drives the GitBook API, and it can do so over either REST or MCP. Because maintenance is part of its stated purpose, `configure-site` applies to existing sites as well as new ones.